**Allowing the agent to record its session state**

Writing `/claude-code/session-id` and `/claude-code/current-issue` to SSM requires permissions that the long-horizon coding agent demo's CDK-generated policies did not include. Four actions close the gap: `ssm:PutParameter`, `ssm:GetParameter`, `ssm:GetParameters` and `ssm:DeleteParameter`. LEARNINGS.md in the `anthropics/riv2025-long-horizon-coding-agent-demo` repository grants them through an inline IAM policy scoped to a single resource pattern, with placeholders for region and account:

```
arn:aws:ssm:<REGION>:<ACCOUNT_ID>:parameter/claude-code/*
```